Building on Claude Managed Agents through the Claude API means working with beta features, which are accessed by way of beta headers. An agent configuration meant to be reused and versioned is defined with `POST /v1/agents` and `GET /v1/agents`. A template for the sandbox that agent sessions use is configured with `POST /v1/environments` and `GET /v1/environments`. The stateful session itself, running in a managed cloud sandbox, uses these:

```http
POST /v1/sessions
GET /v1/sessions/{id}/events/stream
```

In that order, the three beta APIs are Agents, Environments and Sessions.